**Troubleshooting clickable prototypes built in Claude Cowork**

**The screens contain components that are not in your library.** Limit the prompt to your own materials, with wording such as "using only components from our design system library". The Figma connector also helps, since it reads the published components and variables so that the prototype uses the real library.

**The markup differs from what engineering ships.** Use the GitHub connector, which pulls the design-system package. Give Cowork the source files directly as well, because tokens and CSS supplied that way go into the prototype unchanged.

**Clicking does nothing, or the text is lorem ipsum.** Describe what each interaction should do, and ask for realistic sample content.

**The draft misses your structure and voice.** Drop an example you like into the working folder, the folder on your machine that Cowork reads from, and Cowork matches it.

**You don't know where to start reviewing.** Add "flag anything you're not confident about" to the prompt.

**Reviewers are opening a stale emailed file.** Publish the prototype as an artifact, so every reviewer and test participant has one link:

```
Publish that prototype as an artifact. Add a small "v2, v3" version stamp in the corner.
```

Refresh the artifact by re-running the skill that built it, or by scheduling that skill.

**The spec changed and the prototype didn't.** Create a scheduled task by typing `/schedule` in the prompt or opening Scheduled in the Cowork sidebar. This example re-runs a customized version of the Design plugin's `/design-handoff` skill:

```
/schedule Weekdays at 7am, check Prototypes/Invite-Flow for changes and re-run /design-handoff, rebuilding prototype/index.html and bumping the version stamp.
```